**What does a Node.js function for signing Zoom Meeting SDK tokens look like, and which algorithm does it use?**

The Meeting SDK authorization reference in the Zoom plugin from Anthropic's knowledge-work-plugins repository gives a server-side example that uses the `jsonwebtoken` package and the HS256 algorithm. Its `generateSignature` function takes the SDK Key, SDK Secret, meeting number and role. It builds a payload of six claims (`sdkKey`, `mn`, `role`, `iat`, `exp`, `tokenExp`) and returns the JWT (JSON Web Token) signed with the SDK Secret:

```javascript
const jwt = require('jsonwebtoken');

function generateSignature(sdkKey, sdkSecret, meetingNumber, role) {
  const iat = Math.floor(Date.now() / 1000) - 7200; // 2 hours ago
  const exp = Math.floor(Date.now() / 1000) + 10;   // 10 seconds from now
  
  const payload = {
    sdkKey: sdkKey,
    mn: meetingNumber,
    role: role,
    iat: iat,
    exp: exp,
    tokenExp: exp
  };
  
  return jwt.sign(payload, sdkSecret, { algorithm: 'HS256' });
}
```